**What a config writer can expect from srt**

A program that feeds config updates to a running sandbox may close its end early without causing an error, as the command goes on under the most recently applied config. It may also keep its end open, since the sandbox exits together with the wrapped command and does not wait for the close. Writing an invalid config produces a report on stderr, the line is discarded, its text goes to the debug log instead of the terminal, and the earlier config remains. Blank lines draw no message. This describes `--control-fd` in the Anthropic Sandbox Runtime (`srt`).